**Reusing a cached system prompt across Python agents**

Several Python agents on the Claude Agent SDK can draw on a single cached system prompt when each one uses the `claude_code` preset, appends the same instructions, and keeps per-user context out of the system prompt. That context is sent in the first user message instead, which gives auto memory instructions marginally less weight. From `claude-agent-sdk` v0.1.58, the dictionary key that turns this on is `exclude_dynamic_sections`.

```python
from claude_agent_sdk import ClaudeAgentOptions

options = ClaudeAgentOptions(
    system_prompt={
        "type": "preset",
        "preset": "claude_code",
        "append": "You operate Acme's internal triage workflow. Label issues by component and severity.",
        "exclude_dynamic_sections": True,
    }
)
```